**My work laptop keeps refusing Claude Code plugin commands with some "policy" message. Is my install broken?**

Probably not. When an organization deploys managed settings (configuration that an administrator controls) that restrict plugins, Claude Code refuses the affected commands and shows a policy message. The useful step is to work out which setting caused the refusal, so you know what to ask your administrator for. Common ones are `blockedMarketplaces` and `strictKnownMarketplaces`, which govern marketplace sources, the catalogs that plugins install from; `disableSideloadFlags`, which turns off flags such as `--plugin-dir`; and `disableCommandPluginSources`, which stops plugins with a `command` source. Copy the exact wording of the message, match it to the setting, and send both to your administrator with the change you need.